**Forcing a tool call on Claude Fable 5.2**

*My Claude Opus 5 extraction pipeline forces a specific tool through `tool_choice`. What's the equivalent on `claude-fable-5-2`?*

Claude Fable 5.2 rejects forced tool choice: `tool_choice` of `any` or `tool` returns a 400 error, although Claude Opus 5 accepts both. You have two replacements. One is `tool_choice` set to `auto`, an explicit instruction telling the model to use the tool, and `strict: true` on the tools. The other is JSON outputs.

One exception applies. If your organization uses customer-managed encryption keys, strict tool use and JSON outputs aren't available for Claude Fable 5.2. In that case stay with `auto` and the instruction, and check the tool input in your own code.